**Pre-launch checklist for a Go service that calls the Claude API**

Work through these items before deploying code built on the Anthropic Go SDK (`github.com/anthropics/anthropic-sdk-go/v2`, Go 1.25+).

**Create calls**

- Find every call to a create method with restricted retries, such as `client.Beta.Agents.New()`. The SDK repeats these only after a 429 response or a failure to connect, and hands back all other errors unretried, even when the response includes `x-should-retry: true`.
- Confirm that your own error handling looks for the resource before calling the method again. If the server returned an error, or the connection dropped or timed out after the request was sent, the resource may already exist.

**Long generations**

- Flag non-streaming Messages requests that set a large `MaxTokens`. Certain networks cut idle connections after a period of time, and the request can then fail or time out with no response from Anthropic.
- Consider moving longer-running requests to the streaming Messages API through `client.Messages.NewStreaming()`.

**List endpoints**

- Where the service needs every item, use a `.ListAutoPaging()` method, which walks all pages and fetches each new one automatically.
- Verify that each loop advances with `iter.Next()`, reads with `iter.Current()`, and is followed by a check of `iter.Err()`.

```go
iter := client.Messages.Batches.ListAutoPaging(context.TODO(), anthropic.MessageBatchListParams{
	Limit: anthropic.Int(20),
})
for iter.Next() {
	messageBatch := iter.Current()
	fmt.Println(messageBatch.ID)
}
if err := iter.Err(); err != nil {
	panic(err.Error())
}
```